The registered joint confirm is Step 5 of an eval-driven cost-reduction search for a Claude-powered app. It runs after the prompt climb, and after the Step 4 re-probe if that test promoted a cheaper model-and-effort cell. The step re-samples effort around the chosen point at n>=3. That run serves as the pre-registered confirmation of the whole (model, prompt, effort) configuration, and its result is the number to report.